A freelance grant writer worries that if he asks for a change to a budget summary Claude made as an artifact, a bad result will overwrite the version he liked. The beta for asking Claude from inside an artifact, which Anthropic's Claude changelog announced on November 30, 2026, handles edits as versions. Each edit he requests from inside the artifact saves as a new version, and he can reverse it with Undo. He can select the Claude icon in the corner of an eligible artifact he can edit, type a request to tighten the summary, read the result, and use Undo if the new wording is worse. At announcement, the beta was rolling out to some Pro, Max, and Ultra accounts.